**Zoom GraphQL API (Beta) reference in the Zoom plugin**

The Zoom GraphQL API (Beta) reference is a file in the rest-api skill of the Zoom plugin, a partner-built Claude plugin in Anthropic's knowledge-work-plugins GitHub repository. It presents the Zoom GraphQL API as an alternative to Zoom's REST API. According to the reference, this API provides one endpoint for both querying Zoom data (reading it) and mutating it (changing it). Where REST endpoints are fixed, a GraphQL client can request exactly the data it needs.